**Picking a retry approach from the app's constraints**

Two questions tell a developer whether to look beyond API-side retries of refused Claude requests. Does the app's logic determine the replacement model? Then the fitting approach is retrying the refused request on another model. Should the SDK carry out the retry, or is the model or platform missing from those that the server-side feature supports? Then client-side fallback applies. These are the two alternatives to server-side fallback, the beta Messages API feature enabled with `fallbacks`.